**Decision guide: text extraction or PDF support for slide decks on the Claude API?**

You have a slide deck and want Claude to answer questions about it. Two routes are available.

**Option A: extract the text yourself.** A package such as PyPDF can pull the words out of a deck, and you can pass those words to the model. For slides this is often a poor choice. Decks tend to be heavy on charts and graphs, so a model given only extracted text struggles to reach the information it actually needs.

**Option B: send the PDF itself.** PDF support is the Claude feature that accepts a PDF document as input. It processes the file using both extracted text and vision, which makes it a good replacement for a text-only pipeline when the content is visual.

**How to choose**

- *Is the deck full of charts?* Choose Option B. This matters in domains such as financial services, where slides are a critical source of information.
- *Is the deck not yet a PDF?* The Claude Cookbook recipe on charts and slide decks (March 3, 2024) says the best way to get a typical deck into Claude is to download it as a PDF and provide that file directly.
- *Do you need detailed answers?* In the recipe's examples, run on `claude-sonnet-5-5`, Claude looked up a revenue figure on a graph, worked out the change in market count between 2014 and 2021, and divided revenue by units sold.

**Limits of Option B.** The recipe lists a cap of 100 pages in total across all documents in one request, with the stated intention of raising it over time. It also cautions that introducing multimodal PDFs into embeddings can cause problems if the slide content feeds a RAG system.